**`Can't /restart here. Exit and run claude respawn --all`**

Claude Code prints this message when the `/restart` command cannot be used where you typed it. The text names the alternative: exit, then run the respawn command from your shell.

```bash
claude respawn --all
```

`/restart` is entered inside Claude Code, whereas `claude respawn --all` is a shell command, and managing sessions from the shell is the topic it belongs to.